**Q: Why does Binder Gauntlet bother checking for things like a missing tryptophan during the design rounds? Couldn't that wait?**

Waiting makes it expensive. The Binder Gauntlet guide, in Anthropic's anthropics/life-sciences repository, places three checks inside the design loop: no Trp or Tyr in the sequence, labile Asn/Asp motifs in the binding interface, and alanine-heavy stretches that read as hydrophobic on sequence scales. Its back-tests page explains that these problems, which recur in helical de novo panels, cost a redesign when they are found at the end and nothing when they are found at round one. A design with neither Trp nor Tyr is the plainest case: the page calls it "trivial to design out at round one and a nuisance to discover at expression."